**Referring to the signed-in user in a Zoom user-level app**

When a Zoom app authorized through user-level OAuth needs data for the authenticated user, putting a `userId` in the path leads to an invalid token error. The required form, according to the Zoom Plugin for Claude, is a path such as `GET /v2/users/me/meetings`. The word `me` in that path is a Zoom REST API keyword that replaces a `userId` or `accountId`; what it does depends on the type of app, and in user-level OAuth apps it points to the authenticated user.